**PHP shop, running a code-fixing agent that has never had thinking enabled. Is Claude Sonnet 5.6 the right move, and what changes in our limits?**

Yes. For coding, agent and document workloads that ran without thinking, the recommendation is to move to Claude Sonnet 5.6. Thinking can't be disabled on this model and it uses output tokens, so your output limit needs extra room: about 16,000 more, at `low` effort.

In the PHP SDK the parameter is `maxTokens`, the same spelling as in Java. C# and Go use `MaxTokens`, and elsewhere it is `max_tokens`. The figure is an amount to add to your current value, so 4,096 becomes roughly 20,000. If the new limit is greater than 21,333, the SDK requires you to stream the response.